`thinking.block_binding` is a beta field on the Claude API that requires the `thinking-binding-controls-2026-08-01` beta header. Without the header, the request fails with a 400, `block_binding: Extra inputs are not permitted`. On platforms that offer the controls beta, send it:

```
anthropic-beta: thinking-binding-controls-2026-08-01
```

On other platforms, remove `block_binding` from the request and use strip-and-retry, which means stripping thinking blocks from the history and sending the request again.